**Decision guide: which way to change a corporate-legal practice profile**

In the corporate-legal plugin of Anthropic's claude-for-legal repository, the practice profile is the config file that the cold-start-interview skill writes to capture a team's house approach. The skill has Claude end setup with a note headed "Your practice profile learns." According to that note, ten minutes of setup yields a working profile, and a month of use yields one that reads as though the user wrote it. The right kind of change depends on the situation.

**A skill's output feels off.** The note says this usually points to a position that needs tuning, and that the output will tell the user which one.

**The new position can be said in a sentence.** The user can say "update my playbook to prefer X" or "change my escalation threshold to Y", and the relevant skill writes the change.

**One part of the profile needs its questions asked again.** This command re-interviews that part:

```
/corporate-legal:cold-start-interview --redo <section>
```

**The user prefers to make the change by hand.** The config file can be edited directly.

**The difference belongs to one live deal.** The `--new-deal` flag, which applies to the M&A module only, runs a lighter interview about that deal's context and keeps the house approach from the plugin config. Its answers go to:

```
~/.claude/plugins/config/claude-for-legal/corporate-legal/deals/[code-name]/deal-context.md
```

Skills read this file alongside the plugin config, and the deal file wins wherever the two disagree.